**A repository's time with SpecSheriff, stage by stage**

SpecSheriff, a Claude marketplace plugin for spec-anchored development, has skills that match different stages of a project's use of the method. Four of them deal with arriving, bringing in existing work, checking the setup and leaving.

**Taking up the method.** When a project adopts SpecSheriff, the `spec-init` skill sets the repository up. The setup covers four things: the git hooks, the plugin declared for every clone, the settings, and the repository's own guidelines naming the owner.

**Bringing in what already exists.** A project may already have a specification, requirements or design notes. The `spec-adopt` skill turns such documents into nodes of the specification. It also handles the code and tests that the project already has, binding them to the rules with SpecTags.

**Checking the setup.** If the user later suspects that the SpecSheriff tools no longer check the repository, `spec-doctor` applies; this is one of the cases for using it. The skill examines the repository's setup for SpecSheriff, and it goes over the repository's instruction files for agents together with the user.

**Leaving.** The `spec-remove` skill takes SpecSheriff out of a repository and is the reverse of `spec-init`. It removes the git hooks, the plugin declared for every clone and the settings. The specification itself is left as it is.